**We're rolling out Cowork next month. Will I have to set up its security hook separately from the one for chat?**

No separate setup. In a Claude Enterprise organization, one inference hook governs the inference requests behind users' conversations and sessions across all Claude products, sending them to your AI security server for a verdict. That includes, but isn't limited to, claude.ai, Cowork, Claude Code, Claude for Microsoft 365, Claude Tag and Claude in Chrome. The surface doesn't matter either: web, desktop or mobile apps, the CLI and Slack are all covered.

File checks (beta) are the narrower part. They cover only some uploads on claude.ai, so don't assume that file checking extends as far as the hook's prompt coverage.